When a Claude API request reuses stored prompt content and also goes through the Batch API, both price adjustments count. The same is true when it asks for US-only inference on a Claude 4.6 or later model, which adds the 1.1x data residency multiplier. Neither modifier replaces the cache rate, because prompt caching multipliers stack with other pricing modifiers. A cost estimate therefore combines the cache write or read multiplier, with the read value taken for the specific model, and the batch discount or residency factor in effect.